An engineer at an electronics marketplace maintains the internal portal that store staff use every day. He has been asked to add an AI helper there, and his colleagues want charts alongside written answers. He needs to know which pieces already exist.

Anthropic's commerce blueprint includes a merchant agent for the people running a store. In the blueprint's repository, its capabilities ship as skills covering four areas: sales analytics; catalog and inventory management; marketing and promotions; and in-portal UI such as charts and dashboards.

The in-portal UI skill is the one that matches his colleagues' request for visuals. The other areas correspond to what the agent can do: answer questions about what's selling, track stock and flag problems, recommend pricing and promotions, and draft campaigns. He can work with Claude Code to customize the agent for his company.